Windsor.ai for CRM & Pipeline, a plugin in the Claude marketplace, produces several reports that combine marketing and sales data. By campaign, it reports cost per lead, cost per opportunity and cost per won deal. Per channel, it sets closed-won revenue against ad spend. It also reports the funnel from impressions to won deals, the pipeline by stage, and the win rate by source.